**Q: Two services share a conversation. One sends `output_config.effort` set to the model's default, the other leaves the field out. Will they keep busting each other's cache?**

Not over that difference. The Claude API treats a model's default effort, set explicitly in `output_config.effort`, as equivalent to omitting the field. Writing the default out therefore has no prompt-cache cost, and you can pin it in both services if you prefer explicit configuration. The equivalence holds only for the default value. If one service sends a different effort level, that counts as an effort change, which behaves like changing thinking parameters and invalidates the cached messages. Both services also need to call the same model, since prompt caches are model-scoped.